The `id` attribute of an `anthropic_beta_memory` resource, in the Anthropic Terraform provider, is the memory's unique identifier and has the form `mem_...`. It is read-only. When the memory's path inside its memory store changes, the ID keeps its value. Retrieving, updating or deleting the memory is done by passing this ID.